**Pinned snapshot vs. alias vs. model ID for Claude: one place that covers all three?**

There is one. The Claude Platform page "Model IDs and versioning" explains how model IDs, aliases and pinned snapshots work, so you don't have to piece the three concepts together from separate pages. Its address is https://platform.claude.com/docs/en/about-claude/models/model-ids-and-versions.

A model ID is the string that names a Claude model on a given platform, and it can vary between platforms. Claude Opus 4.8, for example, is `claude-opus-4-8` on the Claude API and `anthropic.claude-opus-4-8` on Amazon Bedrock. For how such IDs relate to aliases and to pinned snapshots, "Model IDs and versioning" is the page to read.